Of the `anthropic-version` and `anthropic-beta` headers, only one has to be present when registering an MCP tunnel's CA certificate through the Claude Admin API. A request may omit `anthropic-version`. It must not omit the beta flag, since the feature is in beta: the value `mcp-tunnels-2026-05-19` has to appear in `anthropic-beta`. This rule belongs to Create Tunnel Certificate, `POST /v1/organizations/tunnels/{tunnel_id}/certificates`, a deprecated endpoint that `/v1/tunnels` supersedes.